**Q: I have a suggestion for Claude Code, not a bug. Where do I send it, and will my conversation be uploaded automatically?**

Use `/feedback [report]`, which sends product feedback about Claude Code. It opens the same dialog as `/bug` and follows the same rules. You choose how much session history to include and confirm on a consent screen before anything goes out. Signed in to Anthropic on a first-party connection, your report goes to Anthropic. On a third-party provider, or without Anthropic credentials, it is written to a local archive under `~/.claude/feedback-bundles/` that you forward yourself. Run mid-response, the dialog opens immediately; before v2.1.232 the command was queued until the turn finished.